**`BetaClaudeTagBundleDomainMatch` and related objects**

`BetaClaudeTagBundleDomainMatch` is an object in the beta Claude API that describes the requests a Claude Tag Bundle Domain covers, where a Bundle Domain is an allow or block entry on a Bundle. A request is covered when it fits every field of the object. Two related objects specify the requests to cover: `BetaClaudeTagBundleDomainMatchParam` and `BetaClaudeTagBundleDomainMatchUpdate`. In `BetaClaudeTagBundleDomainMatchUpdate`, a field left out is unchanged.